Grace wants her father to read a Claude chat comparing garden irrigation options, but he has never used Claude. She was about to print the whole thing.

She can invite him by email anyway, because sharing a Claude chat with specific people accepts any address. If the invited person has no Claude account, the invite email leads to sign-up with that address already filled in. A free account is enough to view the chat, and once he finishes signing up, he lands on the chat Grace shared.

One detail matters: he must sign up with the exact email Grace invited. Should he choose to sign in with Google or Apple under a different email, he'll see "You need access" instead of the conversation. Grace should invite the address he actually plans to use.